Reading runner logs, an operator notices a violation recorded for a repository whose committed settings turn off the sandbox, yet the session started anyway. She manages Claude Code self-hosted environments (public beta on Team and Enterprise plans) and wants such sessions stopped.

The log entry came from the repo-settings guard, the runner's scan of each repository's committed settings. The flag `--confine-repo-settings` chooses its mode:

* `warn`, the default, logs a violation and still spawns the session.
* `enforce` refuses the session.
* `off` disables the scan.

Her runners are on the default, which explains what she saw. To harden them for production, she sets `--confine-repo-settings` to `enforce`. The guard runs regardless of `--trust-workspace`, so that flag has no bearing on whether the scan happens.